# How to save a plugin version's zip file with curl

These steps fetch one plugin version's archive from Anthropic's Plugins API, which is open to Claude Enterprise organizations only (not to Claude Console organizations, and not to organizations with HIPAA readiness enabled).

**1. Pick a credential.** The Download Plugin Version Archive endpoint takes an Admin API key that carries `read:plugins` or `read:org_audit`. It also takes a Compliance Access Key that carries `read:compliance_org_data`, but that scope works only while the Compliance API is enabled. Put the key in `ANTHROPIC_API_KEY`.

**2. Set the IDs.** Put the Plugin ID in `PLUGIN_ID` and the Plugin Version ID in `VERSION`.

**3. Send the request.**

```bash
curl https://api.anthropic.com/v1/organizations/plugins/$PLUGIN_ID/versions/$VERSION/content \
    -H 'anthropic-version: 2026-10-21' \
    -H "Authorization: Bearer $ANTHROPIC_API_KEY"
```

The `anthropic-version` header is needed in this call because the call omits `anthropic-beta: ce-plugins-2026-09-01`. The endpoint accepts that beta header without requiring it, and any request that leaves it out has to send `anthropic-version`.

**4. Write the archive to a file.** The response body is the zip, served as an `application/zip` attachment. The attachment's filename comes from the Plugin's name and is not unique, so choose the output name from the two IDs in the path:

```bash
curl https://api.anthropic.com/v1/organizations/plugins/$PLUGIN_ID/versions/$VERSION/content \
    -H 'anthropic-version: 2026-10-21' \
    -H "Authorization: Bearer $ANTHROPIC_API_KEY" \
    -o "${PLUGIN_ID}_${VERSION}.zip"
```